A code-review bot for an internal Git server runs on Claude, and its maintainer saw a good saving after lowering how hard the model thinks by one notch. She now budgets for the same saving again from each further notch.

That control is the effort setting, and its savings saturate stepwise: each step down saves less than the previous one, while variance in the results grows. In an eval-driven cost-reduction search, the rule for effort cuts is to stop inside the noise band, the range of run-to-run variation in the eval.

She should measure each step on her own eval over multiple runs and judge aggregate quality. Each change also needs a cache check, confirming that `cache_read_input_tokens` is nonzero in responses. On the Messages API, changing top-level effort mid-conversation can invalidate all or part of the prompt cache, which would distort her cost numbers.